**Measuring how fast resource updates reach many subscribers**

Knowing how quickly an MCP server answers a request tells you nothing about how well it pushes `notifications/resources/updated` to a crowd of subscribed clients, or how long each of them waits. To test that fan-out, the MCP Inspector can open a set of sessions, subscribe all of them to one resource, and record notification delivery in place of request latency. Name the resource with the load flag `--load-subscribe <uri>`, and set the number of sessions with `--load-subscribers`, which opens a single session when left unset.